Typed into Claude Code, this line calls the `prompt-audit` command of the Claude API skill, which ships with Claude Code:

```text
/claude-api prompt-audit
```

The command goes through the project's prompts and its request code and reports anything that was written for a different model. It then offers its suggested edits as a diff and names the parts it chose on purpose not to change. The developer's job is to review that patch; the command does not hand back a wholesale rewrite of the prompts.